A help desk product builds each request from a ticket's stored thread. Once long tickets start receiving automatic summaries, the developer wonders whether the old messages have to be trimmed by hand before the next call.

They do not. Threshold compaction (beta on the Claude Messages API, `compact_20260112` edit, header `compact-2026-01-12`) puts its summary of older context in a `compaction` block, and on receiving that block the API ignores every content block before it. Two approaches follow. The application can keep the original messages in its list and let the API remove the compacted content. Alternatively, it can drop those messages itself and send only the `compaction` block onward.

Dropping has two cautions. With async tools, only keeping the originals is always safe. When the block's `content` is `null`, nothing was compacted and the originals must stay.